Helen administers Claude for a 40-person software company on the Team plan. She is about to tell the engineers to link their code host accounts so that Claude can read their repositories, and she wants to avoid a wave of help requests.

The feature is Claude's GitHub integration, and it has a precondition on Team and Enterprise plans: a user can connect a GitHub account to Claude only while GitHub is turned on for the organization. With it off, the engineers cannot connect.

Before sending the announcement, Helen, who manages the organization's settings, turns GitHub on in **Organization settings > Connectors** (https://claude.ai/admin-settings/connectors). Each engineer then visits https://claude.ai/customize/connectors/integration-github and selects **Connect** or **Add**, whichever appears for GitHub. After that, **Add from GitHub** shows up in their chats' **+** menu.